**Claude GitHub App: access needed to install it for Code Review**

The Claude GitHub App gives Claude Code's Code Review access to the repositories whose pull requests it reviews. Installing the app and linking it to the Claude organization requires an Owner of the GitHub organization. That role is listed separately from the Owner role or Claude Ship Admin permission in the Claude organization, which covers turning Code Review on. When the GitHub organization's owner is a different person from the one doing setup, that owner should install and link the app before setup starts.